**Q: Retyping tunnel addresses into Zoom Marketplace every morning is wearing me down. A teammate said that paying for ngrok gets you an address that stays put. Is she right?**

She is. ngrok supplies the HTTPS tunnel that Zoom Apps need during local development, and its free URLs change on every restart, which forces you to update four Marketplace settings each time. The Debugging Guide in the Zoom plugin's `zoom-apps-sdk` skill, found in Anthropic's knowledge-work-plugins repository, offers this as a tip: get ngrok's paid plan for a stable subdomain, such as `https://myapp.ngrok.io`. The guide lists that plan at $8 per month. It is a suggestion and not a requirement, since the free tier works as long as you keep the Marketplace URLs current.